**Q: Our legend says the colours are "not confirmed for this plant". I figured I could tell Claude our real targets during the morning report and it would update them there. Does that work?**

No. In the Claude for Manufacturing plugin, a `daily-production-report` run cannot edit the plant profile, so it cannot change a threshold. That takes the profile's two-turn approval (shown first, saved after a yes) via the `onboarding` skill.

The floor schematic reads the profile's `OEE thresholds` line, in the form "good at or above X%, poor below Y%". If that line is missing or a placeholder, the defaults apply and the legend prints once: "Colours use default thresholds (75% / 60%), not confirmed for this plant." The note disappears only when the plant has confirmed values. The legend always prints the active cutoffs.